**Q: I told Claude I wanted to submit my StockPilot workshop solution and expected git commands. Why would it begin by asking me questions?**

That order comes from the submit-solution skill, an instruction file for Claude in the GitHub repository anthropics/cwc-workshops. Its first step tells Claude to ask three questions before touching git, either with the AskUserQuestion tool or in plain conversation:

1. "Which subagent approach did you go with for cycle 3?"
2. "What was the hardest part of the workshop?" The skill offers a specific cycle, a concept, the tooling or the timing as examples.
3. "One thing you'd change about it?"

Claude is to hold onto your answers because they go into the body of the pull request, which doubles as the workshop's feedback form.